TikTok Ads by Markifact is a plugin listed in the Claude marketplace at claude.com/marketplace/plugins/tiktok-ads-by-markifact. It lets a user create TikTok Ads, manage them, and report on them from within Claude. The plugin works through Markifact's TikTok Ads MCP, and Markifact's listing states that every change waits for the user's approval.